**Q: I'm new to the Claude API and learn best by running things rather than reading reference pages. Is there anything hands-on from Anthropic?**

The Claude Cookbooks fit that style of learning. They provide interactive Jupyter notebooks, which are documents that mix explanation with code cells you can run yourself, and they demonstrate what the API can do. Uploading PDFs and working with embeddings were two of the demonstrated capabilities named in a reference answer of the Claude Cookbook guide on retrieval augmented generation, published July 2, 2024. That guide is itself one of the Cookbook entries: it builds a retrieval system over the Claude documentation using Voyage AI embeddings and then evaluates it.